A refused login, such as one with a wrong password, and a broken open connection are different PostgreSQL problems, yet self-hosted Claude Managed Agents reports both the same way. To learn which occurred on the Docker Compose stack, read the server log, and check reachability from server to database if the log mentions neither:

```bash
docker compose logs -f cma-server
```

Either problem shows up as a `not_ready` readiness answer in which the `database` check has the state `failed`.